The routing guardrail in the Zoom plugin's probe-sdk skill tells Claude where to send requests that the Zoom Probe SDK, a client-side diagnostics tool, does not cover. Users who need embedded meeting flows are to be routed to the meeting-sdk skill. Those who need custom real-time session UX are to be routed to the video-sdk skill. When backend orchestration of events or APIs is required, the guardrail says to chain with three skills: rivet-sdk, oauth and rest-api.